iOS or Safari 26.2 is the minimum version for designing physical objects with Claude on an iPhone, on an iPad, or in Safari. The mobile apps for iOS and Android both support this work, although the web and Claude Desktop give the best results. These platform conditions belong to Claude 3D Builds, a beta feature that requires a Pro, Max, or Ultra plan.